**I'm worried that the hourly runtime fee will dominate my Claude Managed Agents bill. How does it compare to tokens in practice?**

Here is one case: a 1-hour coding session on Claude Opus 5.6 that consumes 50,000 input tokens and 15,000 output tokens costs $0.58 USD in total.

- Input: 50,000 tokens at $4 per million tokens is $0.20.
- Output: 15,000 tokens at $20 per million tokens is $0.30.
- Runtime: 1.0 hour at $0.08 per session-hour is $0.08.

Runtime is the smallest of the three items in this session, and output tokens are the largest. Tokens account for $0.50 of the $0.58. Your split will depend on your model, token counts and time in the `running` status. The figures use Anthropic's rates, which don't apply on Amazon Bedrock.